A 440 Hz tone (A4) is what a Zoom Video SDK session receives from the Zoom plugin's Windows virtual microphone example whenever its file stream is not both open and good.

```cpp
if (m_fileStream.is_open() && m_fileStream.good()) {
    // read from the file
} else {
    GenerateSineWave(buffer, SAMPLES_PER_CHUNK, 440);
}
```

With a usable stream, audio comes from a PCM file instead, and an empty read triggers `clear()` followed by `seekg(0)` to return to the beginning. The file is chosen through the `SetAudioFile()` method of the `VirtualMic` class.